Twelve oversight topics run from the informed consent process (10.1.1) to the conflict of interest policy (10.1.12). Between them fall study discontinuation and closure, confidentiality and privacy, future use of stored specimens and data, key roles and study governance, safety oversight, clinical monitoring, quality assurance and quality control, data handling and record keeping, protocol deviations, and publication and data sharing policy. Additional Considerations (10.2), Abbreviations (10.3) and Protocol Amendment History (10.4) come afterward. The twelve form 10.1, Regulatory, Ethical, and Study Oversight Considerations, in the outline of the clinical-trial-protocol skill in Anthropic's anthropics/healthcare repository.